**Registering a US business customer from the command line**

Suppose a platform on the Claude API has an end customer called "Example User": a business in the United States with an active account, opened on 2 November 2024 and tracked internally as `user_12345`. One curl command registers that customer and returns a profile ID to send on later requests made for them.

```bash
curl https://api.anthropic.com/v1/user_profiles -H 'Content-Type: application/json' -H 'anthropic-version: 2026-10-21' -H "Authorization: Bearer $ANTHROPIC_API_KEY" -d '{"external_user_details": {"account_status": "active", "country": "US", "entity_type": "business", "onboarded_at": "2024-11-02T08:15:00Z", "reference_id": "user_12345"}, "metadata": {}, "name": "Example User"}'
```

The command invokes Create User Profile, `POST /v1/user_profiles`.